One endpoint can be subscribed to several kinds of Claude Managed Agents webhook, so its code must work out whether a run started, a session paused at its budget, or something else took place. The outermost `type` in the JSON cannot settle this, because it holds only `"event"`. The specific name, such as `session.status_run_started` or `session.budget_reached`, is nested inside the `data` object under its own `type` key. That nested field, `data.type`, is what a handler switches on, and it is also the value by which an endpoint subscribes to events in the Console.